**How well do you understand the task?**

Before designing a multi-step feature with Claude, ask how well you understand the task. If you can see the exact flow that Claude should follow, you can fix the steps in advance as a series of calls, which is a workflow. If you aren't sure exactly what Claude will be asked to do, you can supply a goal and tools and let Claude find the way, which is an agent. Your understanding of the task decides between these two strategies.